**I want a quick health check for the MCP tunnel proxy on Claude Platform. An HTTPS request with curl to port 8080 should do it, right?**

No, that check fails even on a healthy proxy. Running `curl https://<proxy>:8080` returns `wrong version number`, and that result is expected. The proxy's listener is plaintext WebSocket, and TLS takes place inside the WebSocket stream, so an HTTPS client pointed at the port has no TLS listener to talk to. The error therefore isn't a sign that something is misconfigured.

To confirm the tunnel works, send a request through a Managed Agent or the Messages API. MCP tunnels on Claude Platform are in research preview.